A market-neutral portfolio manager had a flat quarter and has to explain it to the investment committee. She needs to know which slices of the book added return, which added risk, and whether crowded positions played a part.

The Omega Point connector for Claude offers performance and risk attribution for this kind of question. Attribution here means decomposing return and risk into components, and the connector does so along five dimensions: factor, sector, theme, macro and crowding. It handles long-only, long/short and market-neutral portfolios, so her book is covered, as a colleague's long-only fund would be. She asks Claude in plain language to break down return and risk by factor and by crowding, and the connector runs the same analytics that power Omega Point's institutional dashboards. An Omega Point account is required.